To keep experiments apart from production, a developer at a fleet-maintenance company creates a fresh Anthropic organization under the company's existing account and points a test copy of its repair-log summarizer at it. The original organization has an arrangement under which prompts aren't stored, and he expects the new one to inherit it.

It won't. Zero data retention (ZDR), which keeps prompts and responses from being stored at rest after the API response returns except for legal or misuse-prevention reasons, is enabled one organization at a time. Sharing an account with a ZDR organization gives a new organization no coverage.

If he wants the test organization handled like production, he asks the Anthropic account team to enable ZDR for it separately, and repeats that for any organization created later. For the Claude API's Legacy ZDR, the contract terms or the account representative can confirm an organization's status.